**Prose for a consultant or board chair**

When the audience is a consultant or a board chair, a fundraiser may prefer paragraphs to an interactive chart. Claude, in the Claude app, can take the gift pyramid it drew for a campaign goal, meaning the tiered view of needed donations, and write one paragraph for every tier's shortfall in qualified prospects. The user gets this document by asking Claude to write the feasibility memo version of the pyramid.